Eight finished Python functions sit in Lena's file for a library booking assistant, and each needs a nested block of JSON describing its arguments before Claude can use it through the Claude API. Typing them by hand has already cost her an hour on the first one.

Claude itself can generate these tool schemas, the specifications that tell Claude what arguments a function expects and how to use it. Lena copies a tool function's code, goes to Claude, and asks it to write a JSON schema for tool calling. She includes Anthropic's documentation on tool use as context, then lets Claude produce a properly formatted schema that follows best practices. Once the schema is generated, she copies it into her code file and repeats the process with the next function.